A long answer from an agent in Claude Managed Agents can leave the screen blank for the whole duration of a model request. That is the default behavior: the session event stream holds assistant text back and delivers it as a buffered `agent.message` event once the request producing it is done. A client that wants to fill the gap and draw the text incrementally during generation opts its stream connection into the feature called live previews.